**Claude produced a file and I have its ID. How do I get it onto disk in Ruby?**

Download it through the Claude Files API and write the result in binary mode. With the Anthropic Ruby SDK (1.64.0 or later, no beta header), one line does it:

```ruby
File.binwrite(path, client.files.download(file_id).read)
```

Reading from the inside out: `client.files.download(file_id)` fetches the file that Claude generated, `.read` gets its contents, and Ruby's `File.binwrite` saves them at `path`. The variable `file_id` is the ID you already have. The variable `path` is the local destination, and it should be a location that you pick in your own code instead of the name that came with the file.